The `openshell-policy-advisor` skill from NVIDIA OpenShell tells an agent where to send a policy proposal after a `policy_denied` failure and how to wait on it. The agent submits the narrowest proposal to the first address below and then waits on the second:

```
http://policy.local/v1/proposals
/v1/proposals/{chunk_id}/wait?timeout=300
```

In the wait path, `{chunk_id}` is a placeholder and the `timeout` parameter is set to 300.